To include a previously uploaded picture in a Claude Messages API request, a developer adds a content block that carries the file's ID in place of its content:

```json
{
  "type": "image",
  "source": {
    "type": "file",
    "file_id": "file_011CPMxVD3fHLUhvTqtsQA5w"
  }
}
```

That `file_id` comes from the Files API. Besides `image`, the block types that accept such an ID are `document` and `container_upload`.